Zero cache reads on the opening turn of a Claude Messages API conversation are normal. The prompt cache is being filled at that point, so `usage.cache_read_input_tokens` typically shows zero. With cache diagnostics enabled, which compares each request with its predecessor, that opening response also carries `diagnostics` as `null` every time, since no earlier request exists for comparison. Both values are expected and call for no fix. This is the turn where the request opts in with the following JSON:

```json
"diagnostics": {"previous_message_id": null}
```